**Runner (self-hosted Agent Proxy setup)**

A runner, in a Claude Code setup with a self-hosted Agent Proxy, is a pod, VM, or container that registers with Anthropic, takes a session, and checks out its repository. It has the secret it starts with. That's either the environment secret, the credential that registers runners, or, for an on-demand runner, the single-use secret that its `spawn-runner` hook receives.